**`syncClaudeAiPlugins`**

Setting `syncClaudeAiPlugins` to `false` turns off every plugin synced from claude.ai in a machine's Claude Code terminal sessions. You can set it in your user settings, or your organization can set it in managed settings.

```json
{
  "syncClaudeAiPlugins": false
}
```

Claude Code stops downloading synced plugins. At the next start, it moves the ones it already synced to `~/.claude/plugins/.trash/` and no longer loads them.